**Two developers, one interview: how `/claude-api build-eval` adapts**

`/claude-api build-eval`, from the `claude-api` skill, runs an interview of questions and sign-offs. Its product is a runnable eval (inputs, a way to run a Claude app on them and a way to grade the outputs) that the user trusts, as opposed to a document about evals. Two developers can move through the same interview differently.

| | Priya | Marco |
|---|---|---|
| Start | Passes an argument naming her ticket classifier | Runs the bare command |
| First question: what to measure | Her argument is treated as the answer | He is asked directly |
| Multiple-choice decisions | Clicks the first option each time | Accepts most defaults and overrides the grader type |

Both paths work because of how decisions are presented. The grader type, the origin of the inputs, the meaning of "good" and the guardrails that matter are each asked through the `AskUserQuestion` tool as concrete options. The suggested option comes first and carries the label "(Recommended)". Priya, who trusts the defaults, clicks through those questions in seconds. Marco changes course at exactly the point he cares about. Reacting to a proposal is much easier for either of them than answering an open question from scratch. Both still give a written yes at the two required sign-offs, on the inputs and on the grading method.

One condition alters this picture. `AskUserQuestion` may not be available in a headless run, and the interview then proceeds with one short question at a time.